The bootstrap endpoint, which supplies LLM gateway configuration and tokens to the Claude Office add-ins (Excel, PowerPoint, Word, Outlook), is retried when a token-refresh call to it fails. The first retry comes after about a minute. Later attempts follow at growing intervals of up to 90 minutes until a call succeeds. During that period the add-in also calls the endpoint before each message that a user sends, at most once every 30 seconds.